Every request that lists Claude Tag Slack channels through the Claude API has to say which Slack workspace it means, and two identifiers are easy to confuse. The workspace object has an `id`, which is the wrong choice here. The right one is Slack's identifier, for example `T0123ABCD`, shown in channel objects under `slack.workspace_id`. That string goes into the required `slack_workspace_id` query parameter of the beta endpoint `GET /v1/organizations/claude_tag/slack_channels`.